**A conversation about self-hosting, before a Claude Managed Agents prototype**

Two developers were planning an agent that cleans up CSV exports, using the Claude Managed Agents beta on the Claude API.

"I'd run the sandbox on our servers," said Priya. "It feels more serious than letting Anthropic run the container."

Tomas asked whether the tools had to run on infrastructure the team controlled. They didn't. "Then use a cloud environment," he said. "It's the default, the quickstart is built on it, and it's the suggested starting point when you're new or unsure. We host nothing."

"And if we self-hosted anyway?"

"We'd run a worker, the program that carries out the agent's bash and file tool calls. We'd be operating its hosts, hardening them, setting their network limits, and looking after the environment key it authenticates with. Network reach would come from our own policy. Mounting files and GitHub repositories would fall to us, and so would the sandbox lifecycle. Anthropic manages both of those in a cloud environment."

Priya wanted to know who would accept that load.

"Someone whose agent works on data that can't leave their network, for one. In a self-hosted sandbox, the files and processes stay on the worker. In the cloud option, the sandbox's files and state reach Anthropic."

"So self-hosting sends Anthropic nothing?"

"It sends plenty. The conversation history, tool results, skills, and memory stores reach Anthropic either way. If a tool returns rows from a file to the model, those rows arrive at the Managed Agents service, wherever the file is stored."

They created a cloud environment and began on the prompt.